**The "Share" button on a Claude artifact**

"Share" opens an artifact's sharing settings in Claude on the web or Claude Desktop. The steps are:

1. Open the artifact and click "Share."
2. On Team and Enterprise plans, add people from your organization and pick an access level for each. Enterprise plans can add groups too.
3. Below the list of people, open the menu showing who can open the artifact (such as "Only you") and choose who else can.
4. Copy the link and send it.

Claude for iOS and Claude for Android can't change sharing settings.